**Q: I've been hunting for a stream flag to pass to the Claude tool runner in C#. How is streaming supposed to work in .NET?**

In the C# SDK you build the runner as usual and then call `Streaming()` on it. The tool runner is the beta helper that runs your tools and manages the loop with Claude. `runner.Streaming()` returns a nested async sequence, with one inner stream for each API call, so two `await foreach` loops consume it. `calculateSumTool` below is a tool you have already defined.

```csharp
var client = new AnthropicClient();

var runner = client.Beta.Messages.ToolRunner(
    new MessageCreateParams
    {
        Model = Model.ClaudeOpus5_6,
        MaxTokens = 1024,
        Messages = [new BetaUserMessageParam { Content = "What is 15 + 27?" }],
    },
    [calculateSumTool]
);

await foreach (var stream in runner.Streaming())
{
    await foreach (var streamEvent in stream)
    {
        // handle each event here
    }
}
```